**About 10 million input tokens and 2 million output tokens a month, on Claude Mythos 5.1. What happens to that bill on Claude Mythos 5.2?**

At the same token volumes, it falls from $200 USD to $160 USD. Claude Mythos 5.1 charges $10 USD per million input tokens and $50 USD per million output tokens, so you pay $100 for input plus $100 for output. Claude Mythos 5.2 charges $8 USD per million input tokens and $40 USD per million output tokens, which works out to $80 plus $80.

That arithmetic assumes your token counts stay the same and ignores prompt cache reads, which have their own price. After you migrate, re-run your effort sweep and measure a new cost baseline on Claude Mythos 5.2.